Claude Desktop, in its latest version, is required for projects in Claude Cowork. These projects, in their classic version, are workspaces that group related Cowork tasks with their own files, context, instructions, and memory. A user can get Claude Desktop for the first time, or update an existing installation, at claude.com/download.